**Matching a contract type to a skill**

Sparing legal from reading every NDA is the aim of a quick GREEN/YELLOW/RED triage, done by nda-review. Subscription concerns (auto-renewal, price escalation, data exit and SLAs) are handled by the saas-msa-review overlay. A complete comparison of a contract with the playbook, deviations and redlines included, comes from vendor-agreement-review. Translating a finished legal review into two paragraphs for the business is the job of stakeholder-summary. These four skills ship in Anthropic's claude-for-legal Commercial Counsel plugin.